**Claude ended its turn while my async job was still going. Did that cancel the call?**

It didn't. With async tools on the Claude Messages API, the slow tool's call keeps running until its outcome arrives in a later message.

A supported model such as Claude Sonnet 5.6 has two options while a result is outstanding. When it has nothing else to do or say until the result arrives, it calls the wait tool, which your application declares in `tools` and also answers. It can instead end its turn, for example to answer the user, which is what you saw. The job's call stays open in both cases, and your application sends the outcome in another `tool_result` block once the job finishes.